Without touching a terminal, you can ask for Amazon Bedrock zero data retention (ZDR) access for the customers your company serves. The browser route runs through the Amazon Bedrock console: **Trusted access programs** lists a card named **Zero Data Retention for Platforms**, and its **Request access** button begins the flow. **Generate token** produces an application token to copy, and **Continue to Anthropic** takes you to the Anthropic Verification Portal, which asks you to paste it. A page with no such program or button means the request has to be made with the AWS CLI.